"Nothing moves until the registrar says yes or no." That is the requirement for a university's course-scheduling agent on Claude Managed Agents: when it proposes moving a lecture to another room, it must not touch related bookings or draft notices until a person has decided.

This requirement settles the question of async tools, the session setting that lets an agent keep working while its tool calls are open. With `async_tools={"type": "enabled"}`, a pending approval holds only the call it belongs to. The room change would wait, but the agent itself would be free to continue with other work during the registrar's review.

Whenever all work must stop while a person decides, async tools stay off. The developer omits `async_tools` when creating the session, which equals `{"type": "disabled"}`, and the agent does nothing else until its calls have results. The setting is create-only, so it cannot be paused for one decision.